A contracts manager at a food distributor finds a supply contract that has been amended four times. Nobody remembers which terms still apply, and one of them looks like a problem that someone senior must approve.

Two agents in the `commercial-legal` plugin of Anthropic's Claude for Legal fit these two steps. The Amendment Tracer follows how a contract has changed, from its base agreement through every amendment:

```
/commercial-legal:amendment-history
```

Once the issue is clear, the Escalation Router sends it toward the right approver and drafts the request:

```
/commercial-legal:escalation-flagger
```

The first command answers what changed; the second handles who needs to decide and how to ask them. What comes back is a draft for attorney review, and a lawyer takes professional responsibility for anything that leaves the building.